**Decision guide: sharing a Claude artifact by link or by email invitation**

Claude Team and Enterprise plans have two ways for an artifact to reach someone outside the organization. Each has its own switch in Organization settings > Artifacts, and turning on one does not turn on the other.

**Choose External sharing when the audience is open-ended.** This setting lets users share an artifact with anyone who has the link. Most artifacts shared this way open without a Claude account or sign-in, with these exceptions:

- Docs and sheets open only for people signed in to Claude, and those people can only view them.
- Legacy artifacts shared from a chat also require a Claude account.
- Some other artifacts show part or all of their content only after the visitor signs in.

If External sharing is later switched off, public links that already exist stop working until it is switched back on. Artifacts that an Owner allowed individually are the exception.

**Choose Email invitations outside your organization when you can name the recipients.** Users invite specific outside people by email, and each invited person signs in to Claude with the address that received the invitation. Team plans have this setting on by default, and Enterprise plans have it off by default.

**Check whether invitations are available at all.** Some organizations can't invite outside people. They include organizations with HIPAA-ready configurations, customer-managed encryption keys (CMEK), education or K-12 terms, zero data retention with redaction, or a hybrid deployment.

A slide deck for an audience you can't list in advance points to External sharing. A draft for two named partners points to email invitations.